**Q: What does the Claude Approvals YAML look like for "two reviewers, unless Claude's review passes"? I want to see how the exception is expressed.**

The starter policy "Let Claude approve when Code Review passes" does it with an `override`:

```yaml
# .claude/approvals.yml
version: 1
mode: observe
rules:
  - purpose: "A change takes two people. When Claude's review passes, one is enough and Claude approves."
    paths: ["**"]
    verdict: { claude: comments, seats: 2 }
    override:
      - { if: "claude/code_review = pass", verdict: { claude: approves, seats: 1 } }
  - purpose: "A change in a .claude folder takes two people."
    paths: ["**/.claude/**"]
    nested: inherit
    verdict: { claude: comments, seats: 2 }
```

The first rule asks for two people on a change. Its `override` lowers that to one and lets Claude approve when `claude/code_review` reads `pass`. The second rule asks for two people on a change under `.claude/`. The policy can start a billed Code Review at each push, and observe mode is billed too.